**Q: I'm new to using Claude in Slack. I clicked thumbs-down on one of its answers, and now it has gone quiet in that thread. Did I cause that?**

Yes. In Claude Tag, selecting the thumbs-down button under one of Claude's replies also mutes the thread that the reply is in. A muted thread comes back on when you send `@Claude !unmute` there or @-mention Claude with a request. The other way to mute a thread is the `!mute` command, which silences one thread at a time. If you want Claude to stay available in the thread but stop following every reply, tell it there: `@Claude only respond when I @-mention you`.